**Q: I was about to rename a Managed Agents memory on Bedrock to `notes/../Archive//old.md`. Will that work like a filesystem path?**

No, that value breaks three rules. For the `path` body parameter of the Update a Memory endpoint, in the beta Managed Agents memory store API on Amazon Bedrock, a path must start with `/`, and yours doesn't. A path has 1 to 20 segments, the pieces between slashes. No segment can be `.` or `..`, which rules out your `..`, and no segment can be empty, which rules out the double slash.

A valid version spells out the final location:

```json
{"path": "/Archive/old.md"}
```

Pay attention to capitalization as well. Memory paths are case-sensitive, so `/Archive/old.md` and `/archive/old.md` are two different paths.